**Q: My understanding is that I can try Nimbus Land with Claude without entering a credit card. Correct?**

That's correct. If you're new to Nimbus Land, you can create an account at the moment you connect the plugin to Claude. Its Claude marketplace listing says the account starts with a 14-day free trial, and no card is needed. The trial includes $10 CAD of usage, in Canadian dollars, which is the currency that Nimbus Land uses to price its app hosting. The trial is thus defined by two numbers: 14 days and $10 CAD.